"ANTHROPIC_API_KEY not found. Copy .env.example to .env and add your API key." Seeing this message in the Claude Cookbook memory notebook means that no Anthropic API key was set. The notebook stops early with that `ValueError`, before it makes any request to Claude, and the wording tells you the fix. With a key present in `API_KEY`, setup moves on and creates the client of Anthropic's Python SDK:

```python
from anthropic import Anthropic

client = Anthropic(api_key=API_KEY)
```